**Q: Which MeisterTask MCP tools cover checklists and labels, and is there a naming convention?**

Every tool shown in MeisterTask's Claude marketplace listing starts with the prefix `mt_`. The MeisterTask MCP server, which connects a MeisterTask workspace to an AI assistant, has two tools for checklists themselves and three for the items inside them:

```
mt_checklists_create
mt_checklists_list
mt_checklist_items_create
mt_checklist_items_update
mt_checklist_items_delete
```

Labels have four tools:

```
mt_labels_create
mt_labels_list
mt_labels_update
mt_labels_delete
```

A further tool, `mt_batch_execute`, is listed alongside these. One spelling detail matters: the checklist tools use the plural `mt_checklists_`, while the item tools use the singular `mt_checklist_items_`.